**When `processed_at` is filled in on events you send**

`processed_at` is set when an event in a Claude Managed Agents (beta) session finishes processing, and the timing depends on the event type. A sent event such as `user.message` shows it empty for as long as the event is queued behind earlier ones. `user.define_outcome`, `user.custom_tool_result` and `user.tool_result` are the exceptions: the server processes them on receipt and echoes them back with the timestamp already present.